**Putting an "as of" time on a Claude usage chart**

Viewers of a usage chart need to know where the numbers stop being dependable. Anything later than a certain moment is missing or partial, and points shortly or long before it aren't guaranteed complete either. Each response from the Usage and Cost Analytics API (beta) supplies that moment as `data_refreshed_at`. Chart code should also handle the case where the whole requested range has no data available, which yields an empty `data` list and a `null` in that field.